After moving a catalog-tagging agent for an online furniture shop to Claude Sonnet 5.5, its developer notices that the hint "use only approved color names" is sometimes not followed. The loop attaches the hint to every round of tool output.

The hint is a turn-scoped system message in the Claude Messages API, which reaches the model for one turn and then costs no tokens:

```json
{
  "role": "system",
  "clear_at": "next_user_message",
  "content": "Use only approved color names."
}
```

Claude Sonnet 5.5 might ignore a reminder that follows every tool result. On that model, the fix is to send reminders less often, skipping the append on some rounds. Copies already sent stay in `messages` unchanged. Turn-scoped messages are in beta on the same models and platforms as other mid-conversation system messages and require the `mid-conversation-system-clear-at-2026-08-21` beta header.